**How far an `@file` reference reaches in `ant`**

`@file` is the Anthropic CLI's notation for inlining a local file into a Claude API request. In a stdin body or a structured flag value, `ant` replaces any string that starts with `@` with the contents of the named file. The value is written in quotes:

```yaml
system: "@./prompt.txt"
```

There is an exception for stdin bodies. Some nullable strings inside an object do not load the file, and the path travels as plain text. `agent.system` on `beta:sessions create` is one of them.